The `tool.call` hooks of Claude Code's diff mod refresh an open `/diff` pane. An `Edit`, `Write` or `NotebookEdit` call triggers a refresh when it landed, meaning it was not refused and did not fail. A `Bash` or `PowerShell` command triggers one when it was not refused, failed and interrupted commands included. The main loop's first landed edit also pins the repository and asks to open the pane if the terminal has the room, checkpointing is on and it isn't a background session with `tui` set to `default`.